A ski resort's lift-status summarizer runs on backend instances in a VPC (virtual private cloud, an isolated network in an AWS account). To reach Claude, the developer built a small relay server whose only job is forwarding calls outward, and it has become one more thing to patch.

Claude Platform on AWS supports AWS PrivateLink for connecting a VPC to its endpoint, which gives the developer a supported alternative to the home-made relay. The endpoint in question is the platform's base URL:

```
aws-external-anthropic.{region}.api.aws
```

PrivateLink concerns the connection from the VPC to that endpoint. Requests on Claude Platform on AWS authenticate with AWS IAM (SigV4 signing) or a Claude Platform on AWS API key, and Anthropic operates the service and processes the inference inputs and outputs.